Reklame, Råd, Opt, Dig, Design and Studio are the second halves of six company names that share one prefix: TRY Reklame, TRY Råd, TRY Opt, TRY Dig, TRY Design and TRY Studio. All six belong, along with others, to the portfolio of TRY, Norway's largest communications group and a Claude Enterprise customer described in an Anthropic case study.